# Letter to a product manager: what "slow" can mean for our Claude API travel assistant

Hi Tomasz,

You asked why the itinerary assistant feels sluggish and which number we should watch. The general term is latency: the time Claude needs to process a prompt and produce its output. Several things can influence it, including how large the model is, how complex the prompt is, and the infrastructure underneath the model and the point of interaction. A slow reply therefore has more than one possible cause.

Two measurements will come up in our engineering meetings, and they answer different questions.

Baseline latency is the time the model takes to work through the prompt and generate the response, with input and output tokens per second left out of consideration. Treat it as a general impression of how fast a model is.

Time to first token, abbreviated TTFT, starts when we send the prompt and stops when the model generates the first token of its reply. This figure is particularly relevant for an application that streams and wants users to experience it as responsive.

Streaming is the feature I want to propose. At present a traveler stares at an empty panel until the whole five-day plan exists. With streaming enabled, Claude begins sending the response before the full output is complete, so day one appears on screen while the later days are still being written. That can significantly improve how responsive the assistant seems, because people see the output in real time. Our code also gains options: it can handle text as it arrives, refresh the interface, or do other work in parallel.

If we adopt streaming, I suggest we put TTFT on the dashboard, since it tracks how long the model takes to start its answer.

Regards,
Amara